**Metrics scraping plus egress gateway, self-hosted Claude Managed Agents, Kubernetes. Which value do I set?**

That depends on who controls the API port policy. Installing the gateway (`cma-egress`) upgrades the server chart, which adds a network policy that closes port 9464, the metrics port.

In the usual case, set `server.telemetry.prometheus.scraper.namespace` in `cma-server-values.yaml` to the namespace where Prometheus runs.

If you've set `egressGateway.ownAPIPortPolicy: true` to keep your own limit on port 8400, don't use `scraper.namespace`. Allow the Prometheus scraper on port 9464 in your own network policies instead.